**Why bother numbering and naming each knowledge base article for Claude? The body text is the useful bit.**

The number and name give Claude a label to cite. In Anthropic's IT support example, every entry has an `<id>` and a `<title>` next to its `<content>`:

```text
<entry>
  <id>1</id>
  <title>Reset Active Directory password</title>
  <content>1. Go to password.ourcompany.com
2. Enter your username
3. Click "Forgot Password"
4. Follow email instructions</content>
</entry>
```

The prompt's response template has a `<kb_entry>` field for the entry used. Claude's sample reply in that example filled it in "ID: title" form:

```text
<kb_entry>1: Reset Active Directory password</kb_entry>
```

The reply to the remote-access question did likewise with `2: Connect to VPN`. The content supplies the answer, and the ID and title identify where the answer came from.